`task-budgets-2026-03-13` is the beta header that a request must carry to use task budgets, the feature that gives Claude an advisory token budget for a full agentic loop. Task budgets have beta status on every platform that offers them:

* Claude API
* Claude Platform on AWS
* Claude Models on Google Cloud (Anthropic managed)
* Claude Models on Google Cloud (Google managed)
* Microsoft Foundry

With the Python SDK, the header value goes in the `betas` list of the call:

```python
betas=["task-budgets-2026-03-13"]
```